**Ruby dev here. A customer I know is approved shows `nil` for Enterprise Frontier Safeguards in our profile listing. Was the approval revoked?**

That `nil` says nothing about the approval. Listing user profiles on Claude Platform doesn't report Enterprise Frontier Safeguards (EFS) status, so `programs.efs` comes back empty in list results. Ruby shows it as `nil`, Python and Rust as `None`, Java as `Optional.empty()`, and otherwise it's `null`.

To see the real value, retrieve the single profile:

```
GET /v1/user_profiles/{id}
```

There, `programs.efs` holds the customer's `status` (`pending`, `active`, or `rejected`) and `features`. Any code that derives EFS state from list results should switch to retrieving each profile.